`supportedVersions` is a field of `DiscoverResult`, the result that a server returns for `server/discover` in Model Context Protocol (MCP) specification version 2026-07-28. It lists the protocol versions that the server supports. The client should choose one of the listed versions for its subsequent requests. In the specification's example the list has one entry:

```json
"supportedVersions": ["2026-07-28"]
```